An existing agent may drop to standard speed, with no error shown, after self-hosted Claude Managed Agents moves past 0.16.0. Related symptoms are that the agent can't be saved and that a session's model can't be overridden with fast mode. The affected agents have fast mode on Claude Opus 4.8, or on any model served through Microsoft Foundry, Amazon Bedrock, or a `bedrock-invoke` model gateway. Bring them in line with the requirements for fast mode.